# A summary request that never reached the gateway's logs

A firewall, proxy, or sign-in page placed ahead of an LLM gateway can reply to a request in the gateway's place. The sign of this in Claude Desktop on third-party (3P) is that the non-streaming compaction summary request is absent from the gateway's logs. If the request is logged, examine the reply that the gateway itself sent. This check is how you trace a compaction that failed with `API returned an empty or malformed response`.